A data engineer wrote a script that reads Claude Code's saved conversation files line by line to build a weekly report. After an update, the report came out empty.

The script depended on a format that is internal to Claude Code. Every line of a transcript file is a JSON object: a message, a tool use or result, a record of a request Claude Code sent the model, or a metadata entry. That entry format changes between versions, so a direct parser can break on any release.

He should use `/export` for a plain-text transcript that a person reads, or a script interface for structured data: `claude -p --output-format json`, `claude -p --resume`, hooks, or the Agent SDK. This command asks an existing session for a summary and extracts the answer:

```bash
claude -p --resume <session-id> --output-format json "summarize what we changed" | jq -r '.result'
```